The engineers at a restaurant equipment supplier do not use Claude Code, and they want to understand every line that connects an assistant to their systems. They have a catalog, carts and orders, but no service for saved customer preferences.

Claude for commerce, Anthropic's open-source blueprint for shopping and merchant agents, can be adapted by hand without its Claude Code plugin. The work has three steps:

1. Implement the shopping or merchant backend interface over your services. This interface is how the agent reaches your systems.
2. Switch off the systems you don't have with the configuration flags, so that their tools and prompt lines drop out.
3. Set your brand name, assistant name, and voice.

The supplier would implement the shopping interface, turn off what it lacks, and give the assistant its own name and tone. The blueprint is a reference implementation to fork, not a supported product.